Before writing any integration code, a site reliability engineer at a fintech startup wants to see her organization's Claude spending caps in a terminal. She has her key in the `ANTHROPIC_API_KEY` environment variable and wants one command she can paste.

A single curl call to the Claude API's List Spend Limits endpoint does it:

```bash
curl https://api.anthropic.com/v1/organizations/spend_limits \
    -H 'anthropic-version: 2026-10-21' \
    -H 'anthropic-beta: spend-limit-reads-2026-09-26' \
    -H "Authorization: Bearer $ANTHROPIC_API_KEY"
```

The request is a GET with three headers. `anthropic-version` is set to `2026-10-21`, `anthropic-beta` carries `spend-limit-reads-2026-09-26`, which is required while the endpoint is in beta, and `Authorization` sends the key as a bearer token. A 200 response holds a `data` array of up to 20 spend limits by default, plus `next_page`. If the startup is a Claude Console organization, listing is in an early access preview requested through the Anthropic account team.